**What happens to each part of a policy after compilation**

When Claude compiles policy prose in the Claude Cookbook content moderation pipeline, a clause that cannot be enforced is still reported. Such a clause, one with no matching field and no possible judgment, is surfaced rather than dropped, under the key `uncompilable`. Checks that can be enforced appear under `rules`, and any yes/no fields that a model must judge to support them appear under `derived_fields`. Those three keys make up the top level of one JSON document, which the guide calls the compiled ruleset.